The query looked right. A retail data engineer reviewed what her analytics agent ran and found the correct column used correctly, yet the weekly sales total was too low because part of the data had never loaded. Anthropic's data team describes this kind of case in "How Anthropic enables self-service data analytics with Claude" (June 3, 2026): an agent can use the right field in the appropriate way while the data itself is incorrect. The team's answer is to add basic data quality checks, which it calls generally good hygiene. These checks ensure three things about the field the agent references: that it is up-to-date, that it is complete, and that it has no anomalies. The team lists them among its steps for validating the online system.